The owner of a bakery has to hire a shift lead and has never written interview questions. He knows what he wants to learn, such as how applicants handle early mornings and new staff, but the page stays blank.

Tracy AI Interviewer, Qode's plugin in the Claude marketplace, drafts the starting point. He tells it who he is interviewing and what he wants to find out. From those two things it suggests a title, 5 to 8 questions, and the fields each result should report. The fields matter later, because each participant's answers are summarized against them. The suggested questions are a draft: he reviews and edits them in the chat, changing any wording that does not suit the bakery, and then saves the interview.